The owner of a small fabrication plant keeps finding price requests that nobody ever finished, because the questions went out and the buyer never wrote back. She wants those jobs put back in front of her estimator.

The customer-inquiry-intake skill, part of the Claude for Manufacturing plugin in anthropics/claude-plugins-official, handles this by surfacing an inquiry as stale once a configurable interval has passed with no customer reply. The stale notice carries two things with it: the provisional bid/no-bid recommendation and the questions that are still open. With both in view, the estimator can either quote the job with exclusions or drop it deliberately.

One case is exempt. An inquiry that has already been declined is never surfaced as stale, so jobs her estimator has turned down do not reappear as awaiting a reply.